**label_transfer.md in the scvi-tools skill**

`label_transfer.md` is a reference file of the scvi-tools skill, which belongs to the bio-research plugin in Anthropic's knowledge-work-plugins GitHub repository. It sits at `bio-research/skills/scvi-tools/references/label_transfer.md` and is titled "Label Transfer and Reference Mapping with scANVI". Its subject is the use of scANVI, the scvi-tools model exposed as `scvi.model.SCANVI`, to transfer cell type annotations from a reference atlas to query data. The reference atlas is the annotated dataset, and the query is the new dataset that has no annotations yet.